**The "Use custom API key" toggle in Claude Code**

"Use custom API key" is a toggle in Claude Code's `/config` menu that changes an earlier decision about `ANTHROPIC_API_KEY`. In interactive mode, Claude Code asks once whether to approve or decline the key and remembers the answer; the toggle is how you revise it. It is visible only while `ANTHROPIC_API_KEY` is set in the environment. Non-interactive mode (`-p`) works differently and always uses the key when it is present.